To spread the load, an engineer at a weather-alert startup once created a second database and sent some of his agent servers' connections there. The deployment is self-hosted Claude Managed Agents 0.17.0, and he is about to upgrade it.

That split has to be undone first. When you upgrade from 0.17.0 or earlier, the migration or the server fails if the connection strings reach different databases. The reference point is `store.database_url`. Two optional settings must agree with it whenever they are set:

- `store.control_database_url`
- `store.listen_database_url`

He should check each one that his configuration sets and point it at the same database as `store.database_url`. If he never set one of the two, that one needs no change. The corrected values go in the new release's files, prepared while 0.17.0 is still running.